"Painstaking optimization" and "master-level implementation" are two of four phrases suggested for repetition in a generative art philosophy; the others are "meticulously crafted algorithm" and "the product of deep computational expertise." They serve a requirement that the philosophy say several times how the finished algorithm should look: like the carefully refined work of countless hours by a person at the very top of their field. The requirement comes from algorithmic-art, Anthropic's skill for p5.js art in the anthropics/skills repository.